# Worked example: estimating the cost of reviewing one pull request

An owner on a Team plan wants to forecast spending on Code Review for Claude Code, which reviews GitHub pull requests on Team and Enterprise plans (organizations with zero data retention enabled can't use it). Billing follows token usage, and a review averages $15–25. That range is an average rather than a price list: cost scales with the size of the PR, the complexity of the codebase, and the number of issues that require verification.

Consider a pull request whose branch receives five pushes while it is open. The repository's review trigger, the setting for when reviews run, determines the estimate.

- With **Once after PR creation**, the review runs once for the PR, or roughly $15–25.
- With **After every push**, cost multiplies by the number of pushes. Five pushes at the average come to about $75–125.
- With **Manual**, nothing is spent until someone comments "@claude review".

The owner next asks where the charge lands. Code Review is billed through usage credits, separately from the plan's included usage, which it does not draw down. Her company uses Google Vertex AI for other Claude Code features, but that changes nothing: Code Review costs appear on the Anthropic bill, and the same holds for organizations using AWS Bedrock.

After rollout she replaces estimates with observed numbers. Admin settings shows a per-repo average cost column, and the Code Review analytics dashboard charts cost by week.